A conversation in the Claude Agent SDK for Python keeps running even when the write to its session store fails. The SDK treats a failed `append()` on any `SessionStore` adapter as non-blocking, which means the mirrored transcript in S3, Redis, Postgres or a custom backend can end up with a gap that nobody sees. Two signals mark the event: a log entry and an emitted message. Teams running an adapter in production should watch for that message, which is called `MirrorErrorMessage`.